New TRES Finance rollup rules should sit naturally beside the ones an organization already has, so their names follow the pattern of its Active and Pending rules: the same separator, field order and casing, and the same way of writing direction, fees and interval. Each name must be readable, must not repeat within the proposal set, and must be identical across the HTML report, the proposal table and the create mutation's `name` field. Claude takes this naming approach from tres-rollup-rules, a skill in the TRES Finance plugin for Claude Code.